Kofi debugs two MCP servers in one afternoon. The first runs locally over stdio and prints error messages he wants to read. The second is reached over HTTP, and he needs to see its status codes and headers. In the MCP Inspector web client he keeps hunting for a tab that was there a minute ago.

The tab depends on the transport. For stdio servers, the web client shows **Console**, which displays the server process's `stderr`. For HTTP / SSE servers, it shows **Network**, the raw HTTP view with status, headers and bodies. Network and Console never appear together. Kofi reads his local server's errors in Console, and after connecting to the HTTP server he inspects the headers in Network.